**I want to help with MCP but I don't have a feature to propose. I'm decent at reading specs, though. Is there anything useful I can do with that?**

Yes, you can review other people's work. The Model Context Protocol (MCP) project counts reviewing as a way to contribute alongside changing the specification, docs or SDKs, and two kinds of work are open for it. The first is open Specification Enhancement Proposals (SEPs), the proposals that changes to the protocol itself go through. The second is draft pull requests against the specification. SEPs and the specification both live in the `modelcontextprotocol/modelcontextprotocol` GitHub repository. Only members of the `modelcontextprotocol` organization can open pull requests there, but commenting on a pull request needs no invitation or role, so you can leave review feedback as a newcomer.